One call in your code can turn into several requests to Claude when the SDK retries refusals for you. The first model declines, the SDK sends the original request to the next model on your list, and that attempt is billed separately at the fallback model's prices. Depending on the case, you pay for the refusal as well. This is how costs work for client-side fallback, the beta SDK middleware for the Messages API. It does redeem fallback credit automatically, which keeps a cached conversation from being billed as a second cache write.